Can a CI pipeline grant itself admin access to a Claude organization? It cannot: a person has to make that grant on purpose, in the Claude Console, and does so one time per organization. The grant lets automation call the Workload Identity Federation endpoints of the Claude Admin API. It takes the form of a federation rule whose target service account has `organization_role` set to `admin` and whose `oauth_scope` is `org:admin`.